Thinking blocks in previous assistant turns can become part of a Claude prompt cache entry together with the content around them, even though `cache_control` cannot cache them directly. When read from the cache, they count as input tokens. Blocks that the receiving model can read, sent back unchanged, keep the cache intact. If the API drops a thinking block that isn't preserved on a request, the cached prefix changes from that block's position onward on that request. The messages cache is invalidated, and the tools and system caches stay valid.